`unsupported_content_type` and `content_too_large` are the content-related error codes of the Claude API's web fetch tool. The first marks a content type the tool does not support. Text, HTML, and PDF are supported, but that set can expand without notice, so don't rely on the error to block other types. The second appears when a fetched PDF would make the request exceed the PDF page or size limits, or when content other than text, HTML, or PDF doesn't fit in the context window.